**Withdrawing a policy attestation with the Java SDK**

To withdraw a policy attestation on a beta user profile, a caller of Anthropic Java SDK 3.18.0 (2026-12-07) set its value to null; otherwise the value was an object. Such a write, like any read of the attestations, had to pass `platform-efs-attestation-2026-11-05` as a beta value. Only the eligibility list methods supplied that value on their own. The field that holds the attestations is `policy_attestations`.